The Claude Platform, Anthropic's offering for accessing the Claude API and building products, agents, and integrations on it, allows healthcare customers to sign a BAA (business associate agreement). Anthropic states that this BAA comes with no Zero Data Retention requirement. It forms part of the platform's HIPAA-ready option, which also includes a HIPAA-ready feature set in the Messages API.